The full doc in the `handoff` skill of Anthropic's On-Call Kit is the longer document behind the weekly channel message. Claude is told to cover each incident in three parts: what happened (one fresh-reader sentence, with links), what it means (pattern or one-off, and any systemic risk), and what you should do (nothing, monitor, or an action that is named). Open items follow, ranked by "will this page you?" rather than by age. Preventable repeats are called out as playbook gaps with proposed reference-file amendments, under rule 9: "fix the playbook, not just the incident".